**Our plan is to batch up flagged messages and fetch them the night before `content_expires_at`. Safe?**

That plan is risky, because the timestamp isn't a guarantee. In a review item returned by the Claude API's beta Compliance API endpoint `GET /v1/compliance/review/items/{item_id}`, `content_expires_at` is a date-time telling you when to have read the item, and saved any copy you need. The item can stop being readable sooner than that. Treat the value as a latest deadline rather than a promised window: read a flagged message early, and if you need to keep the request and response, save your copy when you fetch it.